**Q: I switch between a personal login and a work login in Claude Code. What happens if I pick up an old conversation while signed in to the other one?**

Claude Code 2.1.339 added a prompt in the terminal that appears before a conversation continues on a different account or organization than the one it started on. It offers three options: exit, change login, or continue in a copy of the conversation.

That release also added two ways to stop seeing the "This session belongs to another account" dialog. The dialog itself gained a "don't ask again" choice, and this setting turns the dialog off:

```
CLAUDE_CODE_DISABLE_ACCOUNT_DIALOG=1
```